LlamaParse, a document plugin for Claude, lists low-quality scans and handwriting among the content it is especially helpful for. Its Claude marketplace listing says that such material needs "specialized document processing beyond what general-purpose models provide". This is the listing's own claim, and it sits beside two other cases named there: complex page layouts and embedded visuals such as charts, images, and tables.